An airline's crew-scheduling helper calls Claude Opus 4.5 in two places: Claude Platform on AWS and Microsoft Foundry. Someone on the team remembers "February" and books the whole cutover for then.

February is an exception that applies on one platform only. Anthropic's November 23, 2026 notice set January 22, 2027 as the retirement date of Claude Opus 4.5 (`claude-opus-4-5-20251101`) on the Claude API, Claude Platform on AWS and Claude Models on Google Cloud (Anthropic managed). Among the platforms that Anthropic operates, only Microsoft Foundry differed. There, an Azure subscription that sent requests to the model before January 22, 2027 got until February 22, 2027. Other subscriptions kept January 22, 2027.

The Claude Platform on AWS deployment must therefore move before January 22, 2027. The Foundry deployment gets the later date only if its own Azure subscription sent Claude Opus 4.5 requests before January 22, 2027.